A freelance web developer has agreed to prototype a feature with Zoom's Probe SDK over a weekend. Two things are missing: the exact name to add to his project's dependencies, and some example code to read first.

According to the Probe SDK Reference Map in the partner-built Zoom plugin for Claude (the `probe-sdk` skill in anthropics/knowledge-work-plugins), the Zoom Probe SDK ships on npm as `@zoom/probesdk`, with its package page at https://www.npmjs.com/package/@zoom/probesdk. The sample source lives in the GitHub repository zoom/probesdk-web, at https://github.com/zoom/probesdk-web.

The two names differ slightly: the npm package is scoped under `@zoom` and is called `probesdk`, while the sample repository adds the suffix `-web`. He puts the first in his dependency list and opens the second to study the example.